A geneticist studying an inherited trait has reads from one individual and wants a list of that person's inherited variants, with notes on their likely functional effect.

This is single-sample germline calling, and the Bio-Research plugin's reference for nf-core/sarek 3.7.1 gives the command:

```bash
nextflow run nf-core/sarek -r 3.7.1 -profile docker \
    --input samplesheet.csv --outdir results --genome GRCh38 \
    --tools haplotypecaller,snpeff
```

Each option has a role. `-profile docker` runs with Docker, `--input` names the samplesheet listing the input files, `--outdir results` sets the output folder, and `--genome GRCh38` picks the reference genome. The `--tools` list pairs `haplotypecaller`, which is GATK HaplotypeCaller, a germline caller, with `snpeff`, which adds functional annotation to the calls.